A release engineer at an online retailer has a loop that keeps fetching a merchandising plugin's newest build, hoping the unfinished safety check will restart. The version stays `errored` with reason `scan_did_not_finish`.

Reading a version through the Plugins API on Claude Platform never starts a content scan, and the API has no request for a new one. Two routes produce a fresh scan of the same files:

- For an organization-owned plugin in a `manual` marketplace, upload the files again as a new version, which gets its own scan.
- Retry the scan in claude.ai, if a retry is offered. It scans the waiting version or, when there is none, the served version, and no other.

The retry cannot reach a pipeline's new build, so this engineer uploads again, provided the plugin is organization-owned and in a `manual` marketplace. With neither route open, the next step is contacting support.